**Q: We installed the Claude GitHub App ages ago. Now GitHub keeps showing "Claude is requesting updated permissions." Can we ignore it? We mostly care that our org's plugin marketplace updates on its own.**

Approve it if you want automatic updates. Automatic sync for a GitHub-synced organization plugin marketplace, available on Claude Team and Enterprise plans, depends on the Claude GitHub App's Webhooks (Read & Write) permission being approved on the installation. Installations created before that permission was introduced don't have it, and GitHub displays the "Claude is requesting updated permissions" prompt for them. A repository admin or organization admin on GitHub has to accept it. Separately, the person who turns automatic sync on or off needs admin-level access to the repository through their personal GitHub connection.